**Q: Who actually has to "finish the egress policy" after adding a forward proxy to a Claude Enterprise MCP tunnel? I can't tell if that step applies to me.**

It applies when your tunnel stack is already running on Helm and you added the forward proxy under `mcpServers` in the chart's egress policy. That entry is temporary, and finishing the policy is the second change that follows it.

The second change takes away the pods' direct route to Anthropic, so timing matters. Make it only after the tunnel client's `doctor` command shows that each pod uses the forward proxy. A tunnel client that lacks the forward proxy's address is connecting directly, and it loses its connection when that route closes.